A contractor named Tomás has inherited a client's Terraform project and needs to look up one particular container of agent memories on Amazon Bedrock. He wonders what the minimum input is, and whether the container's human-readable name would be enough.

In the Anthropic Terraform provider, the lookup is the `anthropic_beta_bedrock_memory_store` data source, which retrieves a memory store, a named container for agent memories. It has exactly one required argument: `memory_store_id`, a String holding the ID of the memory store to retrieve. These IDs have the form `memstore_...`. The store's `name` is a read-only attribute, so Tomás has to supply the ID.

```hcl
data "anthropic_beta_bedrock_memory_store" "client" {
  memory_store_id = "memstore_..."
}

output "store_id" {
  value = data.anthropic_beta_bedrock_memory_store.client.id
}
```

The read-only `id` attribute is that same memory store ID. The provider is public beta software, so breaking changes are possible.